**Choosing the type of GitLab account for Claude Tag**

A GitLab service account is the cleanest choice for Claude Tag's dedicated account on GitLab Premium or Ultimate, because it is clearly non-human. On other tiers, a regular user works the same way and should be treated as a bot seat. Either way the account exists only for Claude, for example `claude@yourcompany.example.com`. Its display name and avatar are what teammates see on Claude's comments and issue activity.